# How to Prepare a Law Enforcement Records Request to Anthropic

These steps are for law enforcement agents who need account records from Anthropic, the company behind Claude.

**1. Confirm that you qualify.** You may request records if you are a law enforcement agent with authority to gather evidence in connection with an official investigation. Requests go to Anthropic by email.

**2. State where your agency is located.** Anthropic asks for five location details: the agency's country, its city, its state or province, its zip or postal code, and its address. Check that your email contains all five.

**3. Name the requesting body.** Give the name of the court, department, authority or agency behind the request.

**4. Identify a contact person.** Provide the name of the person who is handling the matter, for example a detective or an investigator, along with a phone number for that person. Add the official law enforcement agency request email address too.

**5. Explain the legal inquiry.** Anthropic lists two separate items here. One is a description of the legal inquiry, and the other is the matter type of the inquiry. Supply both of them.

Labeled lines make these items easy to check before sending. The labels below cover steps 2 through 5:

```
Country:
City:
State/Province:
Zip/Postal Code:
Agency address:
Court, department, authority or agency:
Contact person:
Contact phone number:
Official agency request email address:
Description of legal inquiry:
Matter type:
```